Consider an agent that has finished its deployment phase and should no longer be offered a `deploy_build` tool. Deleting the entry from `tools` is the wrong move in a Claude API conversation that relies on preserved thinking, since that array should be resent unchanged on every request for earlier thinking to keep verifying. The withdrawal is made by appending one message with `role: "system"` that refers to the tool by reference. In the `inline-tools-2026-09-15` beta, the block inside that message is `tool_removal`.